A message lands in the team chat of a car-wash loyalty app: "Use this service name in your key's access rules." It includes a string to paste. The developer is about to write those rules and can't say where the string came from.

For customer-managed encryption keys (CMEK) on Claude Platform on AWS, the AWS KMS key policy gives key access to one AWS service principal, `aws-external-anthropic.amazonaws.com`. In the policy's statements it appears like this:

```json
"Principal": {
  "Service": "aws-external-anthropic.amazonaws.com"
}
```

The developer should take that name only from Anthropic's published documentation. A principal name that arrives by email or chat is never to be used, so she ignores the pasted string and copies the published one. Each statement that names this principal also keeps its `aws:SourceArn` condition, because all organizations on Claude Platform on AWS share the principal.